Creating a folder, moving a company into it and assigning a named Alert Profile to that folder can all be requested from Claude in one prompt. The user supplies three values: the folder name, the company name and the Alert Profile name. This example appears under the heading "Take action on portfolio" in the Claude marketplace listing for D&B Finance Analytics, which users need a license to use.